**Worked example: two half-right answers and their verdicts**

The Claude Cookbook guide "Retrieval augmented generation" (July 2, 2024) recorded an end-to-end evaluation in which Claude 3 Haiku produced a Generated Answer to each question and Claude 3.5 Sonnet checked it against a Correct Answer. For every comparison the judge wrote out its reasoning between `<explanation>` tags and then placed true or false between `<is_correct>` tags. Two consecutive questions show how it handled incomplete answers.

**Case A: delta types.** The question concerned deltas, the incremental changes carried in a streamed Claude API response. The Correct Answer listed two types: `text_delta` and `input_json_delta`. The Generated Answer identified the text delta and referred to the rest only as "other delta types (not specified)". Claude 3.5 Sonnet treated the missing `input_json_delta` as critical information.

```
<is_correct>false</is_correct>
```

**Case B: availability dates.** The question asked when both Claude 3.5 Sonnet and tool use became available. The Correct Answer gave two separate events: tool use arrived on May 30, 2024, and Claude 3.5 Sonnet reached general availability on June 20, 2024. The Generated Answer stated the June 20 date accurately and omitted May 30. Since only one of the two requested elements was covered, the verdict was again false.

**What the cases share.** Each answer contained a true statement, and each still failed, because Claude 3.5 Sonnet counted the omission of a critical piece of the reference as an incorrect answer. In the same run it also failed an answer for contradicting its reference: that answer said the code did not directly evaluate tone or style, while the reference described evaluating tone and style in a customer service chatbot.